**View role (Claude Security)**

View is the Claude Security Project role for members who just need to stay informed. It is one of three roles offered when you click Share in a Project, the unit of access control and billing that holds the scanned repositories. Updating the status of findings and starting fixes are part of the Triage role, while managing settings and access is part of Full. Claude Security is a beta capability in Claude.ai for Claude Enterprise accounts.